**So I print `block.thinking` and it's just... empty. Am I doing something wrong, or is the model not thinking?**

The empty string comes from a default setting. The `thinking` parameter in the Claude API has a `display` option that decides whether thinking text is returned. On Fable 5/5.1/5.2, Mythos 5/5.1/5.2, Opus 4.7+ and Sonnet 5+, it defaults to omitted, which leaves the thinking text empty. Readable thinking is opt-in through `"display": "summarized"`. In Python:

```python
response = client.messages.create(
    model="claude-opus-5-6",
    max_tokens=16000,
    thinking={"type": "adaptive", "display": "summarized"},
    messages=[{"role": "user", "content": "What is 27 * 453?"}]
)
```

With that option set, you read the summarized thinking from `block.thinking` on the thinking blocks.